**Building a review workflow for agent memory (Python)**

A reviewer wants to see what an agent has saved and fix entries that are wrong. Memory stores in Claude Managed Agents, currently in beta, can be viewed and edited straight from the API, which also lets a developer preload a store ahead of its first session. The review begins with an inventory of each item's `path` and `type`, ordered stably by the server. In the Python SDK it comes from `memories.list`:

```python
page = client.beta.memory_stores.memories.list(store.id, path_prefix="/")
inventory = [(item.type, item.path) for item in page.data]
```